A warehouse supervisor has tried asking Claude about shipment delays a few times, with no plan, and still can't say whether it could handle his weekly delay report. He needs an orderly test. Claude Academy's Claude 101 course describes one, the delegation diligence loop, which checks AI against work you have already done. Its steps run in this order:

1. Identify a specific analytical task to delegate, and be precise about what you need.
2. Find past data where you already completed that analysis.
3. Work with the AI to reproduce it.
4. Evaluate the results systematically.
5. Identify gaps, refine your delegation and test again.

For the supervisor, that means naming the weekly delay report as the task, pulling an earlier week's data along with his finished report, and asking Claude to rebuild it. He then adjusts his request wherever the two differ and reruns it.